# Image time and first boot for a Claude Code self-hosted runner VM

A Claude Code self-hosted runner is the process that takes sessions in a self-hosted environment. When runners send traffic through the self-hosted Agent Proxy (public beta) and run as systemd units on Linux VMs, setup happens in two phases: build the VM image first, then finish each VM at its first boot.

**The image holds what every runner shares:**

- the `claude` user and `/workspace`
- the egress rule, which limits what a runner can reach, with its unit enabled and its kernel settings
- Claude Code
- the Agent Proxy's certificate authorities (CAs)
- the SSH setting
- the runner unit

To update Claude Code on these runners, rebuild the image.

**First boot adds three things, in order:** the hosts entry for the proxy, the secret that the runner starts with, and the start of the unit. Root runs them on the VM:

```bash
echo '<proxy-ip> <proxy-host>' >> /etc/hosts
<secret-command> | install -D -m 600 -o claude -g claude /dev/stdin /etc/claude/environment-secret
systemctl start claude-runner
```

Here `<secret-command>` stands for the command that reads the secret from your secret manager. Two items must never be baked into the image: the secret, and `/var/lib/claude-runner-started`, the directory that the example unit creates when it starts.

Each VM serves a single runner start. A runner is started once, on a fresh VM, and the VM is replaced when that runner exits. Some fleets trigger the replacement from a `/healthz` check. In that case, add the check's source to the `<monitoring-range>` value of the egress rule, and hold back the first check until the runner can register.